**Scope flashcards for the Claude Compliance API**

A scope names something that an API key is permitted to do. Cover each answer and recall it from the scope name. A Compliance Access Key is created in claude.ai on the API settings page, and its scopes are selected at creation.

**Card 1: `read:compliance_activities`**
Reads organization-wide activity events from the Activity Feed. The key type is flexible: any key carrying this scope can make the query. Chats, files, projects, and session transcripts lie outside it and call for the scope on card 2.

**Card 2: `read:compliance_user_data`**
On a Compliance Access Key, this retrieves claude.ai chats, files, and projects. It has a second job that its name hides: listing the sessions that the organization's users run in Claude apps and agents, such as Cowork and Claude Code, and retrieving those sessions' transcripts.

**Card 3: `delete:compliance_user_data`**
Deletes claude.ai chats, files, and projects, again on a Compliance Access Key. Retrieval and deletion are divided between two scopes, so an integration that fetches a project and then removes it needs both card 2 and card 3.

**Card 4: `read:compliance_org_data`**
Lets a key read plugins, connectors, and connector requests through the Admin API. The condition to remember is that those reads depend on the Compliance API being on. Keys lose them when it is turned off and regain them when it is turned back on.

**Self-test.** A script lists Cowork sessions and never deletes anything. Which scope does it need? Answer: `read:compliance_user_data`, on a Compliance Access Key.